`workflows.max_live_threads` covers all of a session's workflow runs, while `workflows.max_live_threads_per_run` covers each new run. Both are dynamic workflow (beta) settings in the settings file of self-hosted Claude Managed Agents, and both limit how many agents work at once. Since each running agent finishes its current model request after the session budget is reached, lowering these values and applying the change reduces the overrun.